"Why can't it open the harbour authority's site?" asks the maker of a ferry-timetable assistant, who has already approved that site in the agent's settings.

In Claude Managed Agents, three separate kinds of restriction can limit the hosts that `web_search` and `web_fetch` reach, so the developer checks each in turn:

1. The tool's own `allowed_domains` or `blocked_domains` list, set on its `configs` entry in `agent_toolset_20260401`. Each tool carries its own list.
2. The environment's `allowed_hosts`, which counts only when the environment uses `limited` networking. `unrestricted` networking and self-hosted environments do not limit the web tools.
3. The organization's domain restrictions, which apply in sessions alongside the tool's own list.

Approving the site on the tool settles only the first. If either of the others excludes the host, `web_fetch` returns an error result and `web_search` leaves out its results.